Finding a bottleneck can start from a single suspect or from the whole project. A developer who already distrusts a particular function can paste it into a browser for immediate analysis, which is the role of Claude.ai. A developer who wants the entire codebase scanned for performance issues can use Claude Code, Anthropic's agentic coding tool for the terminal. Anthropic describes both routes in "Optimize code performance quickly," dated October 6, 2025.